If an embedded Zoom meeting renders black or stays blank, there are three things to examine. One is the page's CSS and z-index. Another is whether the Zoom Meeting SDK integration mode is mismatched between Web Client View and Web Component View. The last is whether the join payload's fields are clean. This guidance is the "Black/blank UI" branch of the decision tree in the Meeting SDK preflight runbook, shipped with the partner-built Zoom plugin in Anthropic's knowledge-work-plugins repository.